Before connecting Claude to an internal course scheduler, a developer at a language school has to tell her manager how much certificate work the team will take on. She wants the choices side by side.

MCP tunnels in Claude Enterprise offer three certificate options. They differ in what you leave to the setup component of the tunnel stack, the tunnel software you deploy. CA means certificate authority, and Owner means Owner or Primary Owner.

| Option | Who creates and adds the CA | Where the CA key is | Who issues and renews the server certificate |
| --- | --- | --- | --- |
| Setup token | The setup component | In the deployment | The setup component |
| Your own CA | You, then an Owner | In the deployment | The setup component |
| Your own server certificate | You, then an Owner | In your own certificate system | You |

The setup token leaves the most to the component, and your own server certificate leaves none of these tasks to it.